**Splitting a large IP allowlist change across requests**

A single request to the Claude API's beta IP Allowlist can add and remove only so many ranges, and a bigger change to an organization's list must be spread over several requests. A request past the limit gets HTTP status 400. Three numbers in the error's details describe the situation: `max_changes` gives the most changes allowed in one request, `added` gives how many ranges the request adds, and `removed` gives how many it removes. They arrive under this code:

```
error_code: "ip_allowlist_too_many_changes"
```